The GitHub integration in the Claude Enterprise plan, introduced on September 10, 2024, was described by Anthropic as the first of the native integrations it was building. Those integrations were meant to connect Claude to customers' most important data sources. Anthropic said such connections would enable Claude to provide more relevant and insightful assistance. The GitHub one syncs repositories with Claude for engineering teams.